**Q: Badger AI's follow-up emails: it actually sends them itself, not just writes drafts, correct?**

Correct, going by what Badger Maps says in its Badger Maps (Standard) listing in the Claude marketplace. The "Automated Follow-Up Emails" feature of Badger AI, the AI layer of the Badger Maps field sales platform, both drafts and sends the messages automatically. It reads a rep's meeting notes and produces personalized follow-up emails for every customer. Badger Maps says the result is that the right message goes to the right person at the right time, "without you lifting a finger." Like the other Badger AI features, it is one that a team opts into.